**I'm new to plugins and never remember slash commands. Do I have to memorize them to use Opsera DevSecOps?**

You don't. The Opsera DevSecOps plugin from the Claude plugin marketplace has four slash commands (`/architecture-analyze`, `/security-scan`, `/compliance-audit` and `/sql-security`), but it also responds to requests written in natural language. Its listing suggests two examples to try:

```
analyze the architecture of this project for risks
```

```
audit this repo for HIPAA compliance
```

The first asks for the plugin's risk-focused architecture review, and the second asks for a compliance audit against HIPAA, one of the four frameworks that the plugin supports.